**The `policy` type when marking ZDR-eligible end customers**

`policy` is the type you set on Claude Platform when you mark an end customer, one of your own customers, who meets zero data retention (ZDR) eligibility criteria that Anthropic approved in writing. Marking takes place after you create user profiles. For end customers who don't meet those approved criteria, check Anthropic's eligibility list too.